Priya builds a writing assistant for a marketing agency. Her users want a "duplicate this chat" button, and she worries that the copy will open empty and force people to explain their brief all over again.

The Claude Agent SDK for Python covers this with `fork_session()`, one of the session management functions available from `claude-agent-sdk` v0.1.51. A fork is a new session file copied from an existing one, and it begins with the same message history as the session it came from. Priya can check this by reading both sessions with `get_session_messages()`:

```python
from claude_agent_sdk import fork_session, get_session_messages

fork = fork_session(source_id, directory=PROJECT_DIR)
source_msgs = get_session_messages(source_id, directory=PROJECT_DIR)
fork_msgs = get_session_messages(fork.session_id, directory=PROJECT_DIR)
print(f"Source has {len(source_msgs)} messages, fork has {len(fork_msgs)}")
```

In Anthropic's Claude Cookbook demo, the same check printed `Source has 3 messages, fork has 3`. The new session's ID is in `fork.session_id`.